**Q: Can Claude Code do a really thorough review of my branch before I merge? And could it review a teammate's GitHub pull request too?**

Both jobs belong to `/ultrareview`, which Claude Code 2.1.111 (April 16, 2026) added. The command runs a comprehensive code review in the cloud, using parallel multi-agent analysis and critique.

What it reviews depends on the argument. With none, it looks at your current branch:

```
/ultrareview
```

Give it a pull request number, in the form `/ultrareview <PR#>`, and it fetches that specific GitHub PR and reviews it. For PR number 482, you would type:

```
/ultrareview 482
```